# How to move Claude for M365 users from a sideloaded manifest to a store listing

An organization that first deployed Claude for M365 as an enterprise sideload can switch to a store listing without losing the chat history, uploaded skills, connector registrations, and sign-in credentials held on users' devices. The opposite move, from a store listing to a sideloaded manifest, also leaves the data intact.

The data survives because the per-app store listings, the enterprise sideload, and custom manifests are all served from `https://pivot.claude.ai`. Browser storage is keyed to that address, so each install on a device opens the same store.

## Steps

1. **Identify the manifest in use.** If the sideloaded manifest is the custom third-party one and users are moving to the standard add-in, storage stays intact but the history list changes, because a new connection mode counts as a new identity. Tell users in advance.
2. **Install the store listing** on the same device.
3. **Expect two entries while both are installed.** When a store install and a sideloaded manifest run at the same time, Office shows two entries. They share storage and one history, so neither holds a separate copy.
4. **Remove the sideloaded entry.** Keeping one entry avoids confusion about which to open.

## Changing listings later

Users may later move to a different store listing, or to a listing published with a new ID. That move keeps their data as well. A new listing brings a new add-in ID, and the ID does not decide which storage the add-in receives.